**Q: Where does `rfq-to-quote` define the shape of the records passed along the chain? I'm trying to find where `bid_decision_state` comes from.**

Look in the shared contract files of the Claude for Manufacturing plugin, two of which the `rfq-to-quote` skill relies on. The first, `shared/contracts/intake-form.md`, defines the handoff, and it includes the fields `geometry_path`, `bid_decision_state` and `inquiry_state`. The second, `shared/contracts/geometry-estimate.md`, defines the output of step 7, the design step, along with what Gate 3 moves. Gate 3 is one of the chain's four approval gates. From the skill's own directory, the two files are referenced as `../../shared/contracts/intake-form.md` and `../../shared/contracts/geometry-estimate.md`.